# Design note: why Roots, Sampling and Logging failed the test for the MCP core

**Principle.** The Model Context Protocol (MCP) specification is meant to stay minimal and focused. SEP-2577 (created 2026-04-14, Final status) gives three marks of a feature that is a candidate for removal: low adoption, overlap with existing alternatives, and an implementation burden disproportionate to its value. The cost of keeping such a feature falls on everyone. Each client and server carries more work, the protocol evolves more slowly, and the specification is harder to learn.

**Roots.** This feature offers a server "informational guidance" on which directories or files to operate on. Because servers are under no requirement to respect roots, the semantics are vague and the utility is reduced. SEP-2577 also noted that few clients implement it, that few servers rely on it, and that other mechanisms overlap with it.

**Sampling.** With Sampling, a server requests an LLM completion from the client. The proposal called the idea conceptually powerful but found weak adoption: it has existed since the November 2024 specification, yet few clients support it. Getting it right demands human-in-the-loop approval, logic for model selection, security considerations and, since SEP-1577, support for tool loops.

**Logging.** Here a server sends structured log messages to clients over the protocol. The objection is low value relative to complexity. Putting log message types, severity levels and the `logging/setLevel` request in the core widens the implementation surface for all clients and servers, while standard logging infrastructure overlaps with the feature.

**Outcome.** SEP-2577 concluded that the three features met its criteria and deprecated each of them.